An old inventory server at a brewery accepts a login name over standard HTTP authentication and has no password at all. Greta, who looks after its systems, wonders whether Claude Tag sessions can use such a login or whether she must invent a password first.

She does not need one. A Claude Tag Bundle credential, a secret that Claude Tag adds to a session's requests to an outside service, supports `auth.type` `basic`. It sends a `username` and a `password` by HTTP Basic authentication. The username is 1 to 512 bytes. The password is up to 8,192 bytes and can be empty.

Greta sends this `auth` object to the beta Claude API endpoint `POST /v1/organizations/claude_tag/bundles/{bundle_id}/credentials`:

```json
"auth": {"type": "basic", "username": "cellar-bot", "password": ""}
```

Neither the username nor the password is ever returned, so she keeps her own record of the login.